chatId is the identifier for the chat threads that the Ivo plugin for Claude leaves in a user's Ivo workspace. Each time Claude sends a query to Ivo through the plugin, that query and the reply from Ivo Assistant are saved together as a chat thread in the workspace, and chatId identifies the thread.